**Passing `next` changed `props` in a Claude Code `ui.render` hook**

`next`, given a copy of the event with changed `props`, keeps Claude Code's own drawing at a render site and alters one detail. In this JavaScript mod hook, `calls` is a variable that another hook increments on each tool call. The spinner, the line that animates while Claude works, keeps its animation and its word, and the new `suffix` follows the word.

```javascript
on('ui.render', { component: 'Spinner' }, async ($, e, next) => {
  return next({ ...e, props: { ...e.props, suffix: ' · tool calls: ' + calls + '…' } })
})
```

The result reads `Thinking · tool calls: 2…`.